**Q: I'm new to this. Does the Lucid connector give Claude anything for setting up documents and keeping them organized in folders?**

It does. The Lucid connector's listing in the Claude marketplace shows six tools for documents and folders. Four concern documents: `lucid_create_blank_document` and `lucid_create_document_from_template` start a new document, either empty or from a template, while `lucid_copy_document_style` copies a document's style and `lucid_get_document_metadata` gets a document's metadata. Two concern folders: `lucid_create_folder` makes a folder, and `lucid_list_folder_contents` lists what a folder holds. These descriptions follow the tool names, which are what the listing gives for each tool.